**How to validate a GitHub plugin marketplace with curl**

These steps call the Plugins API's Validate Plugin Marketplace Repository endpoint, which tests whether a marketplace in a public GitHub repository would synchronize into claude.ai. The Plugins API serves Claude Enterprise organizations only, excluding those with HIPAA readiness enabled; Claude Platform (Claude Console) organizations have no access.

1. **Get the right key.** Use an Admin API key that has either the `read:plugins` or the `write:plugins` scope. The `read:org_audit` and `read:compliance_org_data` scopes do not grant access.

2. **Choose the headers.** The `anthropic-beta: ce-plugins-2026-09-01` header is accepted but optional. If you leave it out, you must send `anthropic-version`.

3. **Set `repository_url`.** This required field is the `https://` URL of a public repository on github.com, naming exactly `owner/repo`. A trailing `.git` or `/` is fine. You get a 400 for a URL over 2,048 characters, another host or scheme, a port other than 443 or 80, embedded credentials, or a path of any other shape.

4. **Optionally set `ref`.** Give a branch name to validate the tip of that branch, or a full 40-character SHA to validate one commit. The field takes a string or null. Without it, the endpoint reads the branch that a synchronization would read, usually the default branch. When that is not the default branch, the `ref` in the report tells you which branch was read.

5. **Send the request.**

```bash
curl https://api.anthropic.com/v1/organizations/plugin_marketplaces/validate_repository \
    -H 'Content-Type: application/json' \
    -H 'anthropic-version: 2026-10-21' \
    -H "Authorization: Bearer $ANTHROPIC_API_KEY" \
    -d '{
          "repository_url": "https://github.com/example-org/example-marketplace",
          "ref": "main"
        }'
```

This call omits the beta header, which is why `anthropic-version` is present.